Diego is building an internal dashboard for a game studio, with one panel per workspace showing its service accounts. While writing the request builder, he is unsure how to tell the API which workspace he means: in the URL, in a query string, or somewhere else.

For the Claude API's beta List Service Account Workspace Members endpoint, the workspace goes in the URL path. The endpoint has a single path parameter, `workspace_id`, a string holding the ID of the workspace whose service account members are listed:

```
https://api.anthropic.com/v1/organizations/workspaces/$WORKSPACE_ID/service_accounts
```

Each dashboard panel sends a GET request with its own workspace's ID substituted for `$WORKSPACE_ID`. The request needs an OAuth access token with the `org:admin` scope, as Admin API keys are not accepted. The ID of an archived workspace produces a 400 error.